Two coworkers at an event-ticketing startup want different things this week. One owns the seat-finder assistant, which calls the Claude API and feels sluggish, and she needs to fix that codebase. The other will build the next agent and wants to watch someone tune speed properly before he starts.

Each has a matching resource on latency, the time a model takes to process a prompt and generate output. She runs `/claude-api latency-optimize` in Claude Code. This Claude API skill command measures where her own application waits for the Claude API and tests changes that cut the wait without lowering output quality.

He follows the Claude Cookbook notebook on latency optimization. It works on a sample agent instead of his code: it builds a latency eval for that agent, applies one technique at a time, and checks that output quality stays above a threshold.